A business development rep has 25 hand-picked prospects to put into a cadence whose emails are written by AI, and she wants to read every one before it goes out. The contact-actions skill in the Common Room plugin, a partner-built plugin in Anthropic's knowledge-work-plugins repository, covers this case. When named contacts are being enrolled and the destination uses prompts from RoomieAI, Common Room's AI that writes these messages, the skill tells Claude to offer a review first.

Claude fetches the drafts with `commonroom_get_message_drafts`, 10 contacts per call, and keeps calling until each named contact has been covered. Her 25 prospects therefore take three calls. If she rewrites an opening line or trims a paragraph, Claude is to apply those edits before the enrollment goes to her for approval.